The earnings-analysis skill of Anthropic's earnings-reviewer plugin (anthropics/financial-services) has a format checklist that calls for 8-12 charts embedded throughout an earnings update. Each chart carries a "Figure X - [Title]" caption above it and a "Source: [Source]" line below it. The charts focus on quarterly trends and highlight changes such as beats, misses and revisions. In its tips, the skill's best-practices guide says quarterly progression charts are the most valuable.